Plugin hooks in Claude Code can block certain actions, and version 2.1.299 changed what happens when that check cannot take place. If the hook cannot be handed the action, or cannot hand back its answer, the action is refused rather than let through. When the action is a tool that already ran, the tool's result is withheld.